Following a rebrand, a marketing firm moved its staff to a new email domain. The administrator who handled the Claude side has left, and her successor cannot tell which steps were finished.

The Claude Compliance API records each stage. `org_domain_add_initiated` means domain verification was initiated, `org_domain_verified` means the domain was verified, and `org_domain_removed` means a domain was removed from the organization. Admin changes to organization discoverability are separate: `org_discoverability_enabled`, `org_discoverability_disabled` and `org_discoverability_settings_updated`.

He checks for completed verification through the activities endpoint:

```http
GET /v1/compliance/activities?activity_types[]=org_domain_verified
```

Listing all six names in the `activity_types[]` array returns the domain and discoverability history together. That filter cannot be combined with `exclude_activity_types[]`.